An engineering manager is drafting a rollout note and needs a list of the sharing and syncing features that go away once IT deploys a sample Claude Code configuration.

In Claude Code's HIPAA settings example (`examples/settings/settings-hipaa.json` in anthropics/claude-code), six keys cover this ground: `disableRemoteControl`, `enableArtifact`, `syncClaudeAiSkills`, `syncClaudeAiPlugins`, `crossSessionInbound` and `skillOverrides`. Together they turn off Remote Control, artifact publishing, claude.ai skill and plugin sync, inbound messages from other sessions, and the `/auto-mode-setup` command.

Auto mode itself, in which a classifier reviews each action in place of a person, stays available. The file's `autoMode` key keeps the built-in auto mode rules in force. The manager's note can therefore say that the `/auto-mode-setup` command is gone while auto mode keeps its built-in rules.